For two days, a cron job at a sports-statistics site has polled a status field, waiting for it to signal that Claude has finished writing to the team's Google Cloud bucket.

That status won't give the answer. With customer-owned storage under Enterprise Frontier Safeguards (EFS, in beta), the bucket's status becomes `draining` (**Draining** in the Claude Console) after the last workspace detaches. It can show early and has no end date, so it isn't something to rely on.

Look at the bucket itself. Send test requests with no sensitive data from each workspace, then list `slab/`, where Sealed Safety Data arrives, using your own bucket name and organization ID:

```bash
gcloud storage ls --recursive --long \
  gs://acme-claude-retention/8a3f2c1e-5b7d-4e9a-a1c6-2f4e8d0b7c35/safeguards-data/slab/
```

Repeat until no new objects arrive. Keep the bucket and Anthropic's access in place even then, until the Anthropic account team confirms that Anthropic has stopped using it.